**I've got a big job and planned to have my Claude Agent SDK agent launch a huge number of subagents in parallel. Any catch?**

Rate limits are the catch. A large fanout, meaning many subagents dispatched in parallel, can hit rate limits, and this is a known limitation of the Claude Agent SDK in TypeScript and Python alike. The remedy is to break the work into smaller batches instead of issuing one wide dispatch. Design that batching into your deployment from the start, so the job is handed out as several narrower groups of subagents.